**Maintenance note: changing the model in a job that auto-resumes**

A nightly Python job writes long product handbooks. It relies on Resumable Messages (beta), which let one assistant turn continue across requests through a resumption token. The job adopted the feature because a handbook needs more output than one request allows. The other reasons to use it are a turn that needs more time than one request allows and long responses that stop in the middle of a sentence or a tool call.

The current code, using the Anthropic Python SDK:

```python
from anthropic import Anthropic, BetaAutoResumeMiddleware

client = Anthropic(middleware=[BetaAutoResumeMiddleware(max_resumes=3)])

with client.beta.messages.stream(
    model="claude-opus-5-6",
    max_tokens=32768,
    messages=[{"role": "user", "content": "Write a 20,000-word handbook on warehouse robots."}],
) as stream:
    response = stream.get_final_message()

print(response.stop_details)
```

**Before editing `model`,** confirm that the replacement supports Resumable Messages. Besides claude-opus-5-6, the choices are claude-opus-5-5, claude-opus-5 and claude-opus-4-8; claude-sonnet-5-6, claude-sonnet-5-5 and claude-sonnet-5; claude-haiku-5-5; claude-fable-5-2, claude-fable-5-1 and claude-fable-5; and claude-mythos-5-2, claude-mythos-5-1 and claude-mythos-5.

**Before editing `max_resumes`,** remember its meaning. The value passed to `BetaAutoResumeMiddleware` is the most resuming requests that one turn may send, so `max_resumes=3` permits three.

**Leave the final check in place.** With automatic resuming, `stream.get_final_message()` can return a handbook that is not complete, either because the turn exhausted `max_resumes` or because it received no token. The job has to examine the last response before it publishes anything, and the `print(response.stop_details)` line records how the response stopped.